Jonas, a platform engineer at a logistics company, wants to customize Claude Code for his team. He has heard of several add-on mechanisms and has been treating them as unrelated features, with no picture of where any of them takes effect while Claude works.

A single idea ties most of them together: the agentic loop. This is the cycle Claude works through for every task in Claude Code, in which it gathers context, takes action, verifies results and repeats until done.

Most Claude Code extension points, including hooks, skills and MCP, plug into specific phases of that loop. For Jonas, a useful way to compare them is to ask which phase of the loop each one plugs into. The rule covers most extension points, not every one of them.